**Which header is mandatory for Get Organization Webhook Endpoint: version or beta?**

*From habit I treat `anthropic-version` as the required one and `anthropic-beta` as a nice-to-have. Does that hold for this Claude API call?*

For this operation it's reversed. On `GET /v1/organizations/webhooks/{webhook_endpoint_id}`, the `anthropic-version` header is an optional string. The `anthropic-beta` header is an array of AnthropicBeta values, and it must include `webhooks-2026-10-07`. Omit that value and the request returns `404`, as if the API did not exist.

You can send both together:

```
anthropic-version: 2026-10-21
anthropic-beta: webhooks-2026-10-07
```

Organization webhook endpoints are a beta feature that Anthropic turns on per organization, so correct headers work only once yours is enabled.